**Turning off a federation rule in one workspace**

When a workload identity federation rule should no longer be enabled for a particular workspace, an administrator removes that enablement through the Claude API. The call is an HTTP DELETE that places the rule's ID and the workspace's ID in the URL:

```
DELETE /v1/organizations/federation_rules/{federation_rule_id}/workspaces/{workspace_id}
```

This operation is named Remove Federation Rule Workspace. It needs an `org:admin`-scoped OAuth access token and does not take an Admin API key.